# Prompts before GitHub write calls after Claude Desktop v3.6556.1

After the Claude Desktop v3.6556.1 release (2026-10-22), nine additional GitHub write tools prompted on each call, including `label_write`, `issue_write` and `pull_request_review_write`. Administrators could allow them by adding a `toolPolicy` key that was either the exact tool name or `"*"`; for `pull_request_review_write`, that option ended with v4.29.0 (2026-10-27). No policy removes the prompt for `actions_run_trigger`, which `toolPolicy` can block but cannot pre-approve. These rules belong to the managed GitHub connector, configured in `managedMcpServers` with `server: "github"`.